**Making an email listener easy to identify**

A file called `auto-archive-newsletters.ts` or `package-tracking.ts` shows its purpose at a glance, and that is the style the email-agent demo in anthropics/claude-agent-sdk-demos asks for: kebab-case that reflects what the script does. People who view the UI should see a readable label such as "Boss Urgent Watcher", which goes in `config.name`. An identifier that is descriptive and shared with no other script, such as `boss_urgent`, goes in `config.id`. These are the naming best practices for TypeScript listeners in the Claude Agent SDK demo.